**Q: We never hooked up our custodian. I figure the prep doc from `/pre-meeting` will nag me about it or show a gap where the Schwab data should be, right?**

It shouldn't. In Claude for Financial Advisors, the `/pre-meeting` skill treats the custodian as optional and tells Claude to omit it entirely when it isn't connected: no read, no "pending", no gap line, no offer to connect it and no mention in the close. Figures that a custodian shares with the portfolio platform, such as balances and holdings, come from the portfolio platform. The custodian is named in one situation only. If you ask what Claude would need, the answer lists the accounts, scheduled transfers and open account alerts it would add.